Federation issuers, the resources that register OIDC identity providers for Anthropic's Workload Identity Federation, are typically created one per environment. A production EKS cluster, a staging cluster, and GitHub Actions would be three separate issuers. Each issuer can then carry many federation rules, which map its JWTs to service accounts, with one rule for every team, namespace, or permission level.